Having typed feedback into the "Add a comment" box on a Claude Design design, a freelance illustrator named Wen wants to submit it without reaching for the trackpad or tabbing over to the send button.

On his Mac, Return posts the comment, and Cmd+Return does the same. On Windows the keys are Enter or Ctrl+Enter. Those keys also send a reply to an existing comment, and they work the same way on a Claude Slides deck. Once a new comment is posted, it opens with focus in its reply field, so anything Wen types next goes into a reply. One exception matters: when he edits a comment that is already posted, only Cmd+Return (Ctrl+Enter on Windows) saves the change, and Return alone doesn't.